# Who is affected when you change an agent? An impact guide

In Claude Managed Agents (beta), other resources can point at an agent: sessions started from it, and agents that delegate to it. This guide covers two operations and what each one touches. Code is Python, and some behavior differs on Amazon Bedrock.

## Updating the agent

*The agent itself* gets a new version if its configuration changed. If the request matches what is already current, the existing version comes back and no new one is created.

*Agents that delegate to it* are untouched. Such an agent names this one in a `predefined_agents` list, under `subagents` or `workflows` in its `multiagent` block, and it keeps referencing the same version as before. Suppose a planner agent lists a summarizer agent, and you improve the summarizer's prompt. The planner continues to delegate to the earlier summarizer until you update the planner so that its list references the new version.

## Archiving the agent

```python
archived = client.beta.agents.archive(agent.id)

print(f"Archived at: {archived.archived_at.isoformat()}")
```

*The agent itself* turns read-only for good. Archiving cannot be undone, and later update requests are rejected.

*Existing sessions* carry on running.

*New sessions* cannot reference the agent, so any service that starts sessions with this agent's ID needs a different agent first.

*Your logs* can take the archive time from the response. The field is `archived_at`, which Java and PHP call `archivedAt` and which C# and Go call `ArchivedAt`.